The Unanticipated Adverse Device Effect Form appears in the example text for device protocols in section 8.3.6, Serious Adverse Event Reporting, of the clinical protocol template in Anthropic's clinical-trial-protocol skill (anthropics/healthcare repository). The study investigator completes the form and submits it to two recipients: the study sponsor and the reviewing Institutional Review Board (IRB). Submission is to happen as soon as possible, and in no event later than 10 working days after the investigator first learns of the effect.